**Our sessions built on Sign in with Claude need a renewed ID token now and then. Must we bounce people through Claude's login each time, or is there a setting for this?**

You can avoid the trip with a refresh token, which gets your app a new ID token without sending the user back to Claude. Two things have to be in place. First, open your app's **Permissions** tab and turn on **Offline access**. Second, put `offline_access` in the `scope` of the authorization request, the first step of the sign-in:

```python
scope = "openid email offline_access"
```

The response to the code exchange then includes a `refresh_token`. Signing in with Claude is a Beta Service, so endpoints, parameters and behavior can change, and it might not be suitable for production use.